**`HSM`, a region, zero and your project: values an EFS setup needs allowed**

The Terraform file for customer-owned storage in Enterprise Frontier Safeguards (beta) encrypts your Google Cloud bucket with an `HSM` Cloud KMS key, so `constraints/cloudkms.allowedProtectionLevels` has to permit `HSM`. The region you choose for the bucket must be permitted by `constraints/gcp.resourceLocations`. A value of 0 needs to pass `constraints/storage.softDeletePolicySeconds`, and the project itself needs to be allowed in `constraints/gcp.restrictCmekCryptoKeyProjects`. One constraint is handled differently, since the setup requires that it not apply to this project at all: `constraints/storage.retentionPolicySeconds`.